**The `jti_reused` entry and its fix**

A `jti_reused` entry in the Claude Console's authentication history marks a replayed assertion in Workload Identity Federation. The assertion is the identity provider's JWT sent for exchange, and one that carries a `jti` claim can be exchanged only once. Typical causes are a retry loop resending the same JWT and a refresh that rereads a token that hasn't rotated. Either way the second exchange fails. Mint a fresh assertion for each exchange.